# Label-based file checks in Inference hooks

Inference hooks, available only to Claude Enterprise organizations, send selected traffic to an AI security server that the organization chooses, and wait for an allow or deny verdict before Claude processes it. File checks are a beta part of the feature. When **Check files** is on, the server receives a message called a file frame for each upload that a file check covers.

The server doesn't need the file itself to reach a verdict. It can decide from the file's Microsoft Purview Information Protection sensitivity labels (MIP labels) and nothing else. **Send file content** is off by default, and in that state a file frame carries neither bytes nor text from the file.

This works because Anthropic does the reading. It looks for labels in four kinds of file: Word, Excel, PowerPoint, and PDF. The labels come from the file's own bytes, and the **Send file content** setting has no effect on that read.

The outcome arrives in `file.sensitivity_labels.type`, which holds one of four answers:

- `found`: the frame's `labels` field lists what Anthropic found.
- `unreadable`: this file can carry a label, but none could be read.
- `not_applicable`: Anthropic doesn't read labels from this file type.
- `not_checked`: the read didn't happen or didn't finish.

The response to each answer is the organization's policy. That policy must cover `not_checked` and `unreadable`, and an unfamiliar value should be handled as `not_checked`.

For `not_applicable`, which images and text files produce, labels say nothing about the file. A person can also bring that answer about, for instance by placing a labeled document inside a ZIP file. The verdict then has to rest on the frame's other fields, plus the file's content if the organization sends it.